**Running a local build inside the Zoom client**

Seeing a locally served Zoom App inside Zoom takes a running server and a tunnel, each started in its own terminal:

```bash
npm run dev
```

```bash
ngrok http 3000
```

Once both are up, the ngrok URL is copied and, if it differs from last time, entered in Zoom Marketplace. The app is then launched from the Zoom client's sidebar or during a meeting, and request logs are read in ngrok's local request inspector. The Debugging Guide in the Zoom plugin for Claude presents this sequence as the common dev workflow.